Every attempt by Dolores, an IT administrator at a logistics firm, to clear Claude's data for a dispatch channel in Slack comes back as a 400. She never switched Claude on for that channel herself, so the refusal puzzles her.

She is calling the Claude API's beta Remove Slack Channel endpoint for Claude Tag, `DELETE /v1/organizations/claude_tag/slack_channels/{id}`. It refuses with HTTP 400 and `error.details.error_code` `slack_channel_enabled` while `enabled` resolves to `true` for the channel. The value that counts is the one a read with `include_inherited=true` returns, so an inherited `true` blocks the request too. The check guards against removing a channel in use by mistake. Dolores sets `enabled` to `false` on the channel first and then repeats the `DELETE`, knowing that what it deletes cannot be restored.